**Q: Puzzled here. The cache hadn't expired, yet my resuming request shows a new cache write after Claude produced a lot of output. What else causes that?**

A growing prompt can. With Resumable Messages (beta), the output from earlier in the turn becomes part of the prompt on the request that resumes it. Prompt caching has a lookback window, and the added output can leave your last cache write outside that window. The result is another cache write, separate from any expiry of a 5-minute cache.

If you run on Claude Models on Google Cloud (Google managed), there are two more possible causes to rule out: the order of the request's JSON fields, and a change to `max_tokens`.